The prompt cache lifetime on the Claude API is counted from the start of the request that writes or reads the cache entry. The end of the response does not start the clock, so generation time uses up part of the lifetime. With the default 5 minutes, a response that takes 4 minutes to stream leaves about 1 minute after completion for a follow-up request to begin and reuse the cached prefix.